**Q: Will adding "8K" or "studio quality" to a nano-banana-2 edit prompt give me a better reference frame for QuickDesign UGC videos?**

No. The UGC video pipeline in the QuickDesign plugin says to strip quality-upgrade words from nano-banana-2 edit prompts, and it names "photo-realistic", "studio quality" and "8K" as examples. Its reason is that these words trigger regeneration, so nano-banana-2 produces a new image instead of editing the existing one.

For UGC (user-generated content) video, the pipeline gives a different anchor phrase: "match the lighting and grain of @Image1". The label `@Image1` refers to the reference image being edited, so the phrase ties the result to the look of the original avatar photo.